**Briefing: Will Larson's webinar on decision-constrained roadmaps**

"How to Roadmap with Decisions Rather Than Dates" is a webinar available on demand on claude.com. Its featured speaker is Will Larson, CTO at Imprint. The session belongs to the Guest Lecture: Leadership in Engineering series, which carries a disclaimer: "Views expressed are the speakers' own, not Anthropic's." The argument summarized below should therefore be attributed to the session and its speaker, not treated as an Anthropic position.

*The premise.* The webinar's description starts from an observation about how engineering leaders have been taught to work. Many of the field's "best practices," it says, were built around managing dates, timelines and priorities. It then points to a change: AI harnesses have improved over the past two years, and that makes a different style of leadership increasingly possible. In this style, the roadmap is constrained by decisions rather than by dates. The description calls an organization that works this way a "decision-constrained engineering organization," and the session discusses how to move toward operating as one.

*The first topic.* The list of what viewers will learn opens with small teams. Larson's session covers how to empower them by reducing handoffs, meaning the points where work passes from one person or team to another, and it names AI discovery as the means of cutting those handoffs down.